**I used to use Shortwave and somebody told me Tasklet is related. What's the connection, and why would an email company build an agent product?**

Tasklet grew out of Shortwave, the AI-powered email client that the same team started building in 2022. Anthropic's Tasklet case study says Shortwave users kept asking, "Can the AI just run automatically?" They wanted their inbox to trigger a HubSpot update, a Notion edit or a Slack message without opening a chat window every time.

While building that, the team saw the idea went beyond email. An agent that could fire on inbox events could fire on webhooks, schedules, RSS feeds or form submissions too. And an agent running unattended in the cloud had no need to live inside an email client.